A maintainer sees the compatibility job fail on a pull request and has to decide whether the author broke something, something went untested, or the job itself never got going.

The exit code of `tfcompat`, the breaking-change tool in Anthropic's terraform-provider-anthropic repository, narrows this down. The tool compares a provider built from checkout OLD with one built from checkout NEW.

| Exit code | Meaning |
| --- | --- |
| 0 | Every settable path of OLD was tested, and NEW is no worse. |
| 1 | There are findings. |
| 2 | The tool could not run. |

Code 1 covers two cases. A path that the tool could not test is itself a finding, of kind `uncovered`, so a 1 does not always mean that NEW behaves worse. She reads the kind of each finding to tell them apart. With a 2, the tool never completed a comparison.